If your Claude Managed Agents code dates from an SDK where a single config type covered every built-in tool, the way it constructs tool overrides needs updating. Go, Java, C# and PHP now expect each item of the agent toolset's `configs` to come from a per-tool type, for instance `BetaManagedAgentsBashToolConfigParams` for `bash`. No rewrite is needed for Python, TypeScript or Ruby code that passes plain dicts or hashes holding only `name`, `enabled` and `permission_policy`.